**Q: Extend plugin for Claude: which tools make classifiers, extractors and the like?**

Extend, the Claude marketplace plugin for turning documents into structured data, lists four creation tools of that kind:

- `create_classifier`
- `create_extractor`
- `create_splitter`
- `create_workflow`

Two related tools appear in the same list: `classify_document` and `deploy_workflow_version`. For context, Extend's marketplace listing says that users can build and test reusable extractors, classifiers and workflows on real documents and then run them at scale in their Extend workspace. It also says the plugin can identify document types and break bundles into separate documents. The tool list contains other names that begin with `create_`, such as `create_evaluation_set` and `create_webhook_endpoint`, which belong to the evaluation and webhook groups.